**What does "limited to billing customers" mean?**

It's a restriction that Anthropic sets on some organizations that pass Claude API access on to their customers. It relates to Linked billing, the Claude Platform OAuth beta in which a customer's own Claude organization pays for requests. Such an organization must bill every model request to a linked user profile, the record that stands for a customer.

Two consequences follow. The common advice to resend a request as one you pay for doesn't apply, because model requests that bill no user profile are refused with `linked_billing_required`. And whatever can't bill a customer, such as Message Batches or Claude Managed Agents, can't be used.